After adding two late speakers to a tracker that Claude created, a hospital's continuing education coordinator notices that the summary still shows the old count. Clicking the cell reveals a typed number rather than a calculation.

The total is hardcoded, meaning it is a static value. If Claude creates a spreadsheet with hardcoded totals, the fix is to ask Claude to rebuild those sections with dynamic formulas that update automatically. She can write:

```
The speaker count and session totals should use formulas like
=COUNTIF() and =SUMIF(), not static numbers. When I add new speakers
or update session types, I need everything to recalculate automatically.
```

With formulas in place of fixed numbers, the totals recalculate when she adds or changes entries. She can confirm this by downloading and opening the spreadsheet file, which holds the formulas.